**I keep seeing two paths for Claude Code Skills, one with a tilde and one without. Typo?**

Both are real, and they serve different purposes. Claude Code finds custom Agent Skills, which are directories containing a `SKILL.md` file, in two locations:

```
~/.claude/skills/    personal Skills
.claude/skills/      project Skills
```

The path with the tilde sits under your home directory and holds personal Skills. The path without it holds project Skills. A Skill that captures how you like meeting notes formatted fits in `~/.claude/skills/`, while one that describes a particular codebase's database schema fits in that project's `.claude/skills/`. Neither location requires an upload through the API, because custom Skills in Claude Code are filesystem-based.